Before running a teardown command while replacing a beta MCP tunnel in Claude Enterprise, read two things: the install name in the command and the directory where it runs. Each old install should be stopped by its own name, `mcp-tunnel` unless it was given another. If the command names the new install, or the shell is in the new install's directory, the replacement is what gets hit. The name to keep out of both stop commands and credential deletions is `mcp-tunnel-3`.